**Letting Claude call S3, Lambda, or DynamoDB without holding AWS keys**

An admin who wants Claude to reach AWS service APIs such as DynamoDB, Lambda, or S3 from Claude Tag can keep the keys away from both the model and its sandbox. Signing happens at the boundary: as a request goes out, Claude Tag's Agent Proxy works out the service and signing region from the hostname and applies the signature with the saved credential. To get this behavior, add a custom connector and set **Credential type** to **AWS SigV4**.